**My understanding is that the PicPay plugin for Claude hands my banking over to the agent and leaves me out of the loop. Is that how it works?**

That isn't how PicPay describes it. PicPay's listing on the Claude marketplace says the user stays in control through approval on their mobile phone; the Portuguese wording is "mantendo você sempre no controle com aprovação via celular" ("keeping you always in control with approval by mobile phone"). In the same sentence, the listing says the plugin lets a user's agents carry out operations, manage "cofrinhos", which is Portuguese for piggy banks, and check balances in real time.